**Which `thinking` setting goes with which Claude model?**

*We've used `thinking: {type: "enabled", budget_tokens: N}` on the Claude API for ages. I'm updating our TypeScript service for newer models. Is that still the way to turn thinking on?*

That form belongs to older models. On Claude Fable and Mythos 5/5.1/5.2, Claude Opus 4.6 and later, and Claude Sonnet 4.6 and later, configure thinking as adaptive: `thinking: {type: "adaptive"}`. Models older than those keep using `thinking: {type: "enabled", budget_tokens: N}`. If your service calls both generations, choose the `thinking` value according to the model.

Here is the adaptive form in the TypeScript SDK, with Claude Opus 5.6:

```typescript
const stream = client.messages.stream({
  model: "claude-opus-5-6",
  max_tokens: 64000,
  thinking: { type: "adaptive" },
  messages: [{ role: "user", content: "Analyze this problem" }],
});
```